**Dependencies across marketplaces in Claude Code plugins**

By default, Claude Code doesn't resolve a plugin dependency that lives in another marketplace (plugin catalog). You install such a dependency manually with `claude plugin install <dep>@<marketplace>` in your shell, adding the same `--scope` you're using for the plugin, and afterward repeat the plugin install. The error that tells you this is needed reads `Dependency "<dep>" (required by <plugin>) is in marketplace "<marketplace>", which is not in the allowlist`.